A Claude API request can leave the Anthropic CLI with no credential at all on `ant` versions older than 2.17.0. It happens when the requested profile doesn't exist and there is no key, token, federation or platform setting: the CLI silently skips the missing profile and never tries the active one. The trigger is a wrong name in `ANTHROPIC_PROFILE`. Version 2.17.0 and later raise an error for that name, except when `ANTHROPIC_API_KEY` or `ANTHROPIC_AUTH_TOKEN` is set.